**Q: I remember the metrics hook in Anthropic's plugin-dev toolkit using plain netcat to push a counter per tool. Is that right?**

That's right. In the advanced reference of the hook-development skill, part of the plugin-dev plugin in `anthropics/claude-plugins-official`, the metrics collection example extracts the tool name from the hook input with `jq` and builds a counter of the form `hook.pretooluse.${tool_name}:1|c`. It pipes that line to `nc -u -w1 statsd.local 8125` to reach the monitoring system. Because the tool name is part of the metric name, each tool gets its own counter. The script only reports and then exits 0.

```bash
#!/bin/bash
input=$(cat)
tool_name=$(echo "$input" | jq -r '.tool_name')

# Send metrics to monitoring system
echo "hook.pretooluse.${tool_name}:1|c" | nc -u -w1 statsd.local 8125

exit 0
```